**Q: Replaced our server API key right after a teammate who knew it resigned. That cuts off anything they scheduled with the old key, correct? This is self-hosted Claude Managed Agents.**

No. Scheduled deployments (agents that your server starts at set times) created with the server API key continue to run after the key is replaced, and their runs still have an administrator's access.

Review them yourself. List scheduled deployments with `server` as the subject in the creator filter:

```
created_by_ids[]=server
```

Send both the `managed-agents-2026-04-01` and `self-hosted-2026-12-01` betas with that request, because otherwise the server lists everyone's deployments. The result covers the deployments created with the server API key, so go through them and decide which ones should keep running.